**Q: I assumed testing models properly means thousands of labeled samples, so I was going to build my Claude app first and compare models later. Bad plan?**

Reverse the order, because the test is much smaller than you think. Before you write production code, set up a simple evaluation: a set of example inputs that you run through each Claude model and score against what good output means for your use case.

About 20 or 30 examples are enough to start, and nothing fancy is required. They should be representative and come from your actual workload. Send them through the Claude API to Claude Haiku 4.5 first, then to Claude Sonnet 5 and Claude Opus 5 if the cheaper model's quality falls short.